To have a plugin available in the cloud threads Claude starts for your project, installing it on your own computer isn't enough, because cloud sessions don't see locally installed plugins. Turn the plugin on for your claude.ai account instead, which you do at claude.ai/customize/plugins. This applies to Claude's Projects feature, a public beta on Pro, Max, Ultra, Team, and Enterprise in which Claude coordinates a stream of tasks as parallel threads.